Ibrahim, a retired surveyor, plans to delete his Claude account and start fresh later under a new one. He registered for a photo-organizing app and a budgeting app using "Continue with Claude."

Because he signed up through Sign in with Claude (beta), he may have no other way to log in to those apps. Before deleting the Claude account, he should add another login in each app, such as a password.

He shouldn't rely on Anthropic to tell the apps about the deletion. His accounts with them stay open. Creating a replacement Claude account isn't a dependable way back in either: a new Claude account gets a new ID, so an app may treat him as a new user.